Update Session Resource (`POST /v1/sessions/{session_id}/resources/{resource_id}`), a Managed Agents beta endpoint on the Claude API, rotates the authorization token of a resource attached to a session. The caller supplies the replacement value in `authorization_token`. Token rotation currently works only for resources of type `github_repository`; other resource types do not support it.

```json
{
  "authorization_token": "ghp_exampletoken"
}
```